"Building with Claude on Google Cloud," Ivan Nardini's session on May 6, 2026 at Code w/ Claude 2026 San Francisco, named in its description the tools planned for its live build of a feedback app. Claude and Google Cloud were to be used, and alongside them three further components: subagents, MCP servers, and custom skills. Code w/ Claude is Anthropic's developer conference.